**Wheel targets of the Claude Agent SDK for Python**

The Claude Agent SDK for Python (`claude-agent-sdk`) builds its wheels on five runners, the machines that execute its GitHub Actions build. Each runner yields a wheel with one platform tag:

| Runner | Platform tag |
|---|---|
| `ubuntu-latest` | `manylinux_2_17_x86_64` |
| `ubuntu-24.04-arm` | `manylinux_2_17_aarch64` |
| `macos-latest` | `macosx_11_0_arm64` |
| `macos-15-intel` | `macosx_11_0_x86_64` |
| `windows-latest` | `win_amd64` |

Two of the five targets are Ubuntu runners, two are macOS runners, and one is a Windows runner.